**"Workflow" names the program, "workflow run" names its execution**

"Workflow" has a narrow meaning in Claude Managed Agents (beta). It is a program, written by the agent itself, that runs many agents in phases and combines what they return. "Workflow run" refers to something else: the server carrying out that program in the background. An agent can write workflows when dynamic workflows are enabled in its `multiagent` field, using the `multiagent_20261001` type, which is not offered on Amazon Bedrock.